The base HTML template of `/build-dashboard`, a skill in Anthropic's Data Analyst plugin (`data`), loads two libraries from cdn.jsdelivr.net. Each tag has a sha384 `integrity` hash and `crossorigin="anonymous"`:

```html
<script src="https://cdn.jsdelivr.net/npm/chart.js@4.5.1" integrity="sha384-jb8JQMbMoBUzgWatfe6COACi2ljcDdZQ2OxczGA3bGNeWe+6DChMTBJemed7ZnvJ" crossorigin="anonymous"></script>
<script src="https://cdn.jsdelivr.net/npm/chartjs-adapter-date-fns@3.0.0" integrity="sha384-cVMg8E3QFwTvGCDuK+ET4PD341jF3W8nO1auiXfuZNQkzbUUiBGLsIQUE+b1mxws" crossorigin="anonymous"></script>
```

The body is a `dashboard-container` holding a header with the title and filters, then `kpi-row`, `chart-row` and `table-section` blocks, and a footer reading "Data as of:".